A shell script at a board-game rules helper reported no Claude spend for its main model all month, and nobody noticed because the request succeeded each time. The model name in the URL had a transposed letter.

The Usage and Cost Analytics API (beta) doesn't reject a misspelled model name. The filter matches nothing and no error comes back. One way to get correct names is to group by `model` without a filter and copy the values from the response.

In a query string, a list filter is written with brackets and appears once for each value:

```text
GET /v1/organizations/analytics/cost?starting_at=2026-09-01T00:00:00Z&ending_at=2026-10-01T00:00:00Z&models[]=claude-opus-5-6&models[]=claude-sonnet-5
```

The two `models[]` values combine with OR, so the result covers either model. The request also carries the `anthropic-beta: analytics-usage-cost-2026-08-24` header and an `anthropic-version` header.